# Glossary for the Delete project endpoint

These entries define the terms that appear around Delete project, a permanent delete in the Compliance API for Claude Enterprise organizations. The call requires the `delete:compliance_user_data` scope.

**Classic project.** A project that bundles chats, marked `is_coordinated: false`. Delete project refuses it with 409 for as long as any chat is attached.

**Project in the new projects experience.** One ongoing conversation in which Claude coordinates related work and starts a thread for each task, marked `is_coordinated: true`. Delete project removes it together with its remote sessions, its attachments, and the memory that Claude keeps for it. Some content can be left behind.

**Remote session.** What a project in the new projects experience holds in place of chats. A session that is running when its project is deleted stops.

**Erasure.** The step that follows a successful delete of such a project. The API stops returning what was deleted, and the stored content is then erased, apart from content that the delete can leave, such as published artifacts and some remote sessions.

**Upgraded project.** A classic project that was upgraded to the new projects experience. Its chats can continue in sessions in the cloud. The upgrade moves most of the owner's sessions in it to the new project, so Delete project can delete some of them. A chat that loses its session stays, and Get chat messages still returns its messages, but it can stop taking new messages and lose content that only the session held. Delete chat is the call that removes it.

**Chat opened from a Cowork session.** If the project's owner opened a chat from a Cowork session and the delete removes that session, the chat can stop taking messages. Its survival after the call is not something to rely on.